An agency's Claude Code cloud workload is lumpy: quiet most mornings, then crowded before client deadlines. Their sysadmin, Beatriz, has been starting extra worker processes by hand whenever tasks pile up.

A Claude Code self-hosted environment, which runs cloud sessions on the organization's own infrastructure, offers two ways to supply runners, the programs that claim and execute those sessions. Beatriz can start runners herself and keep them running. Or she can run the autoscaling orchestrator, which starts runners as sessions queue and so takes over the job she is doing manually.

The orchestrator is a second process that she hosts herself, so it runs on her infrastructure in addition to the runners. With either approach, the environment is set up once and appears in the environment picker on every supported surface. Self-hosted environments are in public beta for Team and Enterprise organizations and are off by default.